A colleague's advice to the developer of a spreadsheet-formula helper is to turn on verbose logging and paste everything into a support message, because the CloudFormation deploy for a new bucket failed for no obvious reason. For customer-owned storage in Enterprise Frontier Safeguards (EFS, in beta), half of that advice is risky. Don't add `--debug` to any command, since debug output can include your AWS session token.

Two routes reveal the reason for the failure:

- Run the two read-only commands that the **Create in AWS** step of the Claude Console's **Connect storage** dialog shows below the deploy command.
- Open the stack in the AWS CloudFormation console and read its **Events** tab.

If the cause is still unclear after that, send all of the output to your Anthropic account team.